**Which model replaces Claude Opus 4.6, and should I brace finance for a bigger per-token rate?**

The recommended migration target is Claude Opus 5.6, the current Opus model, and its base rates are lower on both sides. Input drops from $5 to $4 per million tokens, and output drops from $25 to $20 per million tokens. For 10 million input tokens and 2 million output tokens, Claude Opus 4.6 comes to $100 at base prices ($50 plus $50), while the same token counts on Claude Opus 5.6 come to $80 ($40 plus $40). That comparison assumes equal token counts. Claude Opus 4.6 predates the tokenizer introduced with Claude Opus 4.7, which fits fewer words into the same number of tokens.